**Q: I figured fast mode in Claude Managed Agents is a switch I can turn on for any Claude model. True?**

A: No. The API reference in Anthropic's launch-your-agent skill limits fast mode to Opus 5.5, Opus 5 and Opus 4.8. You enable it by passing the agent's model as an object with a `speed` field:

```json
{"id":"claude-opus-5-5","speed":"fast"}
```

That object form accepts two more settings. The `effort` field takes values from `low` to `max`. The `inference_geo` field takes `"us"` or `"global"` and applies to Claude 4.6 and later models, so its model condition differs from the one on fast mode.